**I'm writing a small Go helper that turns a tool's output string into a Claude Managed Agents result. How does the session know which tool call my result belongs to?**

It matches on `CustomToolUseID`, which holds the ID of the `agent.custom_tool_use` event that you are answering, a value such as `"sevt_abc123"`. Your helper therefore needs two inputs, that event ID and the text. The text is wrapped as an `OfText` block inside the `Content` slice:

```go
result := &anthropic.BetaManagedAgentsUserCustomToolResultEventParams{
    CustomToolUseID: "sevt_abc123",
    Content: []anthropic.BetaManagedAgentsUserCustomToolResultEventParamsContentUnion{{
        OfText: &anthropic.BetaManagedAgentsTextBlockParam{Text: "All 42 tests passed."},
    }},
}
```

With the Anthropic Go SDK, this value becomes the `OfUserCustomToolResult` variant of an event sent by `client.Beta.Sessions.Events.Send`. Skip the helper entirely when the call's `evaluated_permission` is `deny`, as such a call gets no result. An `ask` is confirmed before the tool runs.